# Design note: tracing the advisor on the Messages API and on Managed Agents

The advisor tool calls a model, and it leaves different OpenTelemetry spans depending on where it is used. A dashboard that covers both the Claude Messages API and Claude Managed Agents needs a separate rule for each.

## Messages API

The Claude API emits an `anthropic.model_request` span for each run of a model and places it under the step that made the request. That step can be the API request (for example `anthropic.messages.create`), an `anthropic.session.turn`, an `anthropic.compaction`, or, on the Messages API only, a tool that calls a model. The advisor tool is such a tool, so its model request hangs under a tool span.

Failures also read differently. An ordinary failed model request sets `error.type` to the error type, such as `rate_limit_error`, or to `api_error` when no error response came back. For the advisor tool, `error.type` is the `error_code` from the tool's error result.

## Managed Agents

Here the API emits no tool span for the advisor tool. It also emits none for multiagent tools, for tools in a self-hosted sandbox (the SDK worker emits those spans), or for uses that the server denies under the `auto` permission policy or that the application denies in a `user.tool_confirmation` event.

Advisor work is visible on the `anthropic.session.turn` spans of the advisor thread. Filter on `gen_ai.agent.name` equal to `anthropic.advisor`, and read `gen_ai.request.model` for the advisor's model. Grouping by `gen_ai.agent.id` won't work, since an advisor thread's spans lack it. They also lack `gen_ai.agent.description`, `gen_ai.system_instructions` and `gen_ai.input.messages`.